Phone verification is mandatory for all new Claude users, and no option exists to skip it. Because the verification code is delivered by text message, creating and using a Claude account requires a phone number that can receive texts. A person whose phone cannot receive text messages must get access to a number that can before the account can be created.